Four analysts report to Yuki, a director of financial planning and analysis (FP&A) at a consumer electronics firm, and each builds "downside" a little differently. Executives notice that the scenarios change character depending on whose name is on the deck.

Yuki has already taught Claude her forecasting rules and saved them as a custom skill, a saved task that runs with her standards, named `/forecast-scenarios`. Sharing that skill with her teammates addresses the inconsistency. It carries her driver tree (the structure linking business inputs to results), her scenario sensitivities and her memo format. Once she shares it, every FP&A partner runs the same model the same way. Leadership then sees one consistent set of scenarios, no matter which analyst owns the number.